**Q: I just want to give one Slack channel access to a single repo in Claude Tag. Do I really have to build a whole bundle for that?**

No, Claude Tag lets you add one item without a bundle. Go to `claude.ai/admin-settings/claude-tag`, open the **Channels** tab under **Claude's access**, and pick the place you want: the **Slack** page (every connected workspace and channel), a workspace's page, or one channel's page. Select **Add** under **Claude's access** and choose **Repository**. The same menu offers **Connector**, **Plugin**, and **Skill**. The dialog opens on the tab for the kind you picked, and its **Connectors**, **Plugins**, **Skills**, and **Repositories** tabs let you switch to another kind.